One string appears twice when an MCP server is added to a Claude Managed Agents agent in Go: the server's name. It is first assigned in the server declaration, next to the URL, and then used again by the toolset entry that brings in the server's tools. A constant keeps both uses identical. The two places are `Name` in the `MCPServers` slice and `MCPServerName` in `anthropic.BetaManagedAgentsMCPToolsetParams`, both part of the beta `anthropic.BetaAgentNewParams`.

```go
const serverName = "github"

servers := []anthropic.BetaManagedAgentsURLMCPServerParams{{
    Name: serverName,
    URL:  "https://api.githubcopilot.com/mcp/",
}}
tools := []anthropic.BetaAgentNewParamsToolUnion{
    {OfMCPToolset: &anthropic.BetaManagedAgentsMCPToolsetParams{MCPServerName: serverName}},
}
// passed as MCPServers: servers and Tools: tools
```